**We run our own workflow engine. If the thesis changes and the model needs rebuilding, my understanding is that the Pitch Agent template hands off to another agent and we can route that ourselves. Correct?**

That's correct. In the Pitch Agent managed-agent template in anthropics/financial-services, rebuilding the model after a thesis change is done through a handoff. The orchestrator emits a `handoff_request` for `model-builder`, and that request is then routed as a new steering event.

The routing can be done by the repository's `scripts/orchestrate.py` or by your own workflow engine. If you use your own, `scripts/orchestrate.py` is still the place to look, because it shows the allowlist and payload-validation pattern for these handoffs.